Even deleting an entire organization does not remove one trace of a Security posture attestation in claude.ai: a separately held record of who attested to the security control. That record also outlasts deletion of the attesting account and any clearing or replacement of the attestation. The comment, the written answer that can be saved with an attestation, is never part of it. The place that can hold this record is the Activity Feed.